**Freshness banner in Claude for Manufacturing artifacts**

The freshness banner is, in the words of the Claude for Manufacturing artifact style guide, "the one component that is not optional." Any page built on export-sourced data opens with it, ahead of the numbers, per `absent-is-not-zero.md`. For each data source it states when that source last refreshed and the window it covers. It is a panel titled "Sources" with a four-column table:

```html
<div class="panel freshness">
  <h2>Sources</h2>
  <div class="table-scroll">
    <table>
      <thead><tr><th>Source</th><th>Last refreshed</th><th>Covers</th><th>Status</th></tr></thead>
      <tbody>
        <tr>
          <td>NetSuite</td>
          <td class="num">Sep 8 06:10</td>
          <td class="num">Aug 1 – Sep 8</td>
          <td><span class="status status--good">Live</span></td>
        </tr>
      </tbody>
    </table>
  </div>
</div>
```